A freelance translator's nephew sets her up with an agent that keeps notes on her clients' preferred terms. She wants to know two things: whether the notes are in place before the agent starts working, and whether a copy is left behind in the folder afterwards.

His setup is the docker-memory demo in the anthropics/claude-quickstarts repository, which runs each managed-agent session in its own Docker container. Inside it, the Python SDK's `EnvironmentWorker` downloads the session's memory store, the server-held set of memory files, before the session's tools run. The files land in `/mnt/memory/<store-slug>`, so they are already present at the first tool call. On teardown the worker removes that directory. The server keeps the memories, which is why containers are disposable. The container log shows the download ahead of the tool calls:

```
downloaded N memories ... -> /mnt/memory/user-preferences
```